**`CreateBO` and `CreateGroupBO` (Zoom Windows Meeting SDK)**

`CreateBO` and `CreateGroupBO` are methods of `IBOCreator`, the interface for the Creator role in Zoom Windows Meeting SDK breakout rooms. According to the Zoom plugin's breakout rooms example in Anthropic's knowledge-work-plugins repository, the meeting host receives this role and can create rooms. `CreateBO` makes one room from a wide-string name. `CreateGroupBO` makes a batch from an `IList<const zchar_t*>*` of names. Each returns a bool that reports success.

```cpp
bool success = creator->CreateBO(L"Discussion Room 1");

IList<const zchar_t*>* roomNames = /* your list of names */;
success = creator->CreateGroupBO(roomNames);
```